Hemi coaches a junior rugby team and has a draft grant application almost ready. His AI has given him a closing date and the eligibility rules for the funder. He wonders how current that information is and whether he can rely on it alone.

The details came from Community Funding NZ, All Too Human's plugin for New Zealand community grant funders. According to All Too Human's listing, the data is kept fresh by the company's own crawler, a program that collects information from websites automatically, and is reviewed by All Too Human. The listing also carries a warning: "Deadlines and criteria can change, so always confirm on the funder's own website before applying."

Hemi's next step is therefore to open the funder's own website, check the closing date and the criteria there, and only then submit the application.